`delete_broadcast`, `delete_custom_field`, `delete_sequence` and `delete_sequence_email` are deletion tools in the Kit MCP, the Claude marketplace listing that connects Claude to an account at the creator email marketing service Kit. Their names give their targets: a broadcast, a custom field, a sequence and an email within a sequence. A further tool, `bulk_delete_tags`, deletes tags in bulk.